An internationalized hostname has to be converted to Punycode, the ASCII encoding marked by `xn--`, before a Claude Managed Agents web filter accepts it. Other names cannot be listed at all: `localhost`, anything under `.internal`, `.local`, `.localdomain`, `.localhost` or `.invalid`, a one-label name such as `intranet`, a suffix standing alone such as `co.uk` or `com`, and every notation of IP address. The resulting 400 error names the list and the zero-based position, for example `allowed_domains.0: IP addresses are not supported...`. Both `allowed_domains` and `blocked_domains` on `web_fetch` and `web_search` enforce these rules.